**Our integration queues up events and flushes them to a session in one request, sometimes 120 at a time. It runs fine against self-hosted Claude Managed Agents 0.18.0. Will it survive the move to 0.20.0?**

The large flushes won't. In 0.20.0, a single request became limited to sending at most 50 events, and a bigger batch returns a `400` error.

Change the client to split each flush into requests of 50 events or fewer. A queue of 120 events, for example, can go out as three requests of 50, 50, and 20. Flushes that already hold 50 events or fewer are within the limit. Make the change before the maintenance window so that the client is ready when the new release starts.